A chess-coaching site stores the model for each lesson type in a database column. Before pointing the site at its new Google Cloud setup, the developer wants a quick way to find rows that need editing.

Searching the column for `@` does it. Claude Models on Google Cloud (Google managed) puts an `@` before the snapshot date in the IDs of models earlier than Claude 4.6. Claude Models on Google Cloud (Anthropic managed), the Claude API run by Anthropic and reached through a Google Cloud project, writes a hyphen in that position. For Claude Haiku 4.5:

```text
Google managed:     claude-haiku-4-5@20251001
Anthropic managed:  claude-haiku-4-5-20251001
```

The name and the date stay the same, and only the separator changes. The rule applies to models earlier than Claude 4.6, so the developer updates those rows and confirms the results against the list of API model IDs.